**I set `between_tools` on Sonnet 5.5 and my agent is barely any faster. Did I do something wrong?**

Probably not. On the Claude API, Sonnet 5.5's `thinking: {"type": "between_tools"}` skips the thinking before a reply's first output and keeps a lighter amount between tool calls. That saves time only when a reply would otherwise open with a long think. If your agent's replies always start with a lookup, there is no up-front thinking to skip, so little changes. The setting makes a bigger difference when you prompt for a long written reply, such as a memo that explains a decision. It works only at `high` effort or below, and you should check accuracy on your evals, since the speed can cost correct answers.